**Q: If the Anthropic SDK retries a request, do I get one OpenTelemetry span per attempt? And what about paging through a long list?**

Retries and pages behave differently. An `anthropic.<resources>.<method>` span, the SDK's span for a method that sends a request (for example `anthropic.models.list`), covers its whole request with retries included. Several attempts therefore stay in one span, and the `http.request.resend_count` attribute records how many resends occurred. Pagination is separate: the request for each later page of a list gets its own span, so fetching three pages yields three spans.

As for contents, the SDK span has each attribute of the Claude API span with the same name, provided that the SDK has the value.